**My target implies a multiple above both the stock's history and its peers. How does the initiating-coverage skill handle that?**

Two of the Task 3 sanity checks in the initiating-coverage skill (anthropics/financial-services) cover this case. The historical multiple check asks whether the implied multiple is in line with the company's historical trading range, and if it isn't, the analysis has to explain why. The peer comparison check asks whether a premium or discount versus peers is justified by fundamentals, and it names three to examine: growth, margins and market position. In your situation, the valuation would need an explanation for departing from the historical range and support from those fundamentals for the premium over peers.